**Q: stdout or stderr for `ant` error messages? I'm writing a wrapper and getting conflicting answers from coworkers.**

Your coworkers may both be right, because it depends on which version of the `ant` CLI (Anthropic's command-line client for the Claude API) each one runs.

| Output | Before 2.17.0 | 2.17.0 and later |
|---|---|---|
| Method, URL, status | stderr | stderr |
| Error message | stdout | stderr |

Take this failing call:

```sh
ant beta:agents retrieve --agent-id bogus --transform-error error.message -r
```

From `ant` 2.17.0, the message arrives on stderr together with the method, URL and status. Earlier versions sent the message to stdout. A wrapper that reads only stdout therefore finds the message on older installs and misses it on newer ones.